Raising is all that background work has to do to report a failure in Anthropic's Python loop for async tools on the Claude Messages API. If the tests of the `api` package raise `RuntimeError("The test run was stopped.")`, Claude receives the result below, built from the package name, the error type and the message. Work that returns normally has its return value sent as `content`, and `status` is omitted. Once the future is done, the loop tells the two cases apart with `future.exception()`.

```json
{"type": "tool_result", "tool_use_id": "<id of the call>", "content": "api: RuntimeError: The test run was stopped.", "status": "failed"}
```